**Q: I blamed our proxy for cutting the event stream during a lengthy data export tool call, but the network team sees nothing wrong. Could Claude Managed Agents be closing it?**

It could. In a session with async tools, one long call can leave the stream with no event for several minutes, and the server can then end the stream with no error. Your client sees the stream finish and has no exception to catch.

A stream that ends this way doesn't tell you that the turn is over. Reconnect, read the session's history for anything you missed, and go on reading. Streams can also simply drop, and the recovery is the same. Stop only at an idle other than `requires_action`.